**When the assistant works through a teammate's own links**

Account managers at an advertising agency have linked their own tools on claude.ai, and the assistant in Slack now draws on those links when they ask for things in a channel. Samir, who administers the agency's Enterprise plan, wants results from those links to get a review step.

In Claude Tag, which is Claude working in Slack channels, these links are personal connectors: a member's own claude.ai connectors, which Claude can use for that member's requests in a channel. Admins don't connect anything for them.

Samir goes to `claude.ai/admin-settings/claude-tag` and opens the **Personal connectors** tab under **Claude's access**. It covers what Claude holds for review when it uses members' own connectors. Requiring review of personal connector results is available on the Enterprise plan, so his agency qualifies. Claude Tag itself runs on both Team and Enterprise plans.